**`grade` and `explanation`**

`grade` is the score key of a `results.jsonl` row in the `/claude-api hillclimb` workflow, which iterates on a Claude-powered app against a fixed eval. It accepts a bool, a number, or a `{metric_id: number}` dict. `explanation` is an optional sibling key shaped as `{metric_id: "judge reasoning"}` and meant for judge-kind metrics, those declared with `"kind": "judge"`. This excerpt scores three metrics and explains one of them:

```json
{ "grade": {"pass": 1, "quality": 7.2, "verbosity": 3.0},
  "explanation": {"quality": "Cites two sources; balanced."} }
```